`add_response`, an application helper that appends Claude's response to `messages`, runs late in Anthropic's Python loop for async tools on the Claude Messages API. For a response with tool calls, it is invoked only after the hold (the period when a `wait` call is left unanswered) is over and the results are ready. An error during the hold therefore leaves no unanswered call in the conversation.

```python
late_results = take_finished(limit)           # the hold
# ... build first_results for the response's own calls ...
add_response(response.content)                # stored only now
add_results([*first_results, *late_results])  # the results follow at once
```